**Q: When I get a spend limit back from the Claude platform's organization API, how can I tell who or what it applies to?**

Look at the `scope` field of the `SpendLimit` object, which says what the limit applies to. It is a tagged union on `type`: the scope value has several possible shapes, and its `type` tells you which one you have. Each variant carries the identifier for its own scope.

The variants include `SpendLimitUserScope`, `SpendLimitSeatTierScope` and `SpendLimitRBACGroupScope`, along with four more. Code that handles spend limits should therefore read the scope's `type` first and then take the identifier that the matching variant carries. The scope's `type` is separate from the object's top-level `type`, which is always `spend_limit`.